**`repository_limit_exceeded` messages**

`repository_limit_exceeded` (`400`) comes with one of two messages in the Claude Tag API, a beta for Claude Enterprise organizations only:

```text
a list to which the update adds an entry holds at most 1000 entries; `owner/*` in `repositories` grants a whole GitHub organization
```

```text
the bundle would hold access in more GitHub accounts, or to more repositories in one, than a bundle can
```

The first concerns the length of a list that gains an entry. The second concerns the Bundle's caps on accounts and on repositories per account. Send a list within the limits.